`ant auth login` is only one way to authenticate the `ant` CLI, Anthropic's command-line tool for the Claude API. It uses a browser OAuth flow against the Claude Console. The alternatives include Workload Identity Federation, an API key, and Google Cloud credentials, the last of which apply to Claude Models on Google Cloud (Anthropic managed).